A city's public-works office routes pothole and streetlight reports through an agent on Claude Sonnet 5. Each request resends the instructions and all earlier turns, and the developer is thinking of moving to a weaker model to afford it.

Turning on prompt caching should come first, because it cuts spend without touching quality. With caching, the Claude API stores the repeated front of the prompt, and later requests read it at the cache-read price ($0.20 USD per million tokens on Claude Sonnet 5) in place of the input price.

Anthropic tested exactly this on/off comparison on August 19, 2026, running its 20-issue triage job on Claude Sonnet 5 three times each way with `max_tokens` at 700. A session averaged $3.36 USD with caching off and $0.57 USD with it on, an 83% saving. The figure comes from one job, so compare the office's own `usage` numbers.